Marguerite is comparing security suppliers for an engineering company whose staff use Claude Cowork daily. One requirement is that the chosen agent can watch the commands Cowork runs on laptops, and a colleague suggests simply packaging whichever agent they buy.

That approach works only for certain suppliers. In the endpoint detection and response (EDR) sensor integration, in beta for Team and Enterprise plans, Claude Desktop installs a sensor package in the local Cowork virtual machine only if the package is signed with the key of an approved EDR vendor. The approved vendors are AIR, CrowdStrike, Evoke Security, Kontext, Neo, Netzilo, Palo Alto Networks, Pluto Security, SentinelOne, Tanium, Upwind, and Zscaler.

Marguerite can check her shortlist against those twelve names. A package without an approved vendor's signature isn't installed, and a vendor missing from the list can apply to join the integration.